**Hearing from Claude when a recurring job finishes or fails**

The person who created a recurring job in Slack can receive a notice when it completes or fails, but only if their Slack account is connected to their Claude account. That notice is the exception to a general rule against Claude messaging individuals directly for a channel's job. Its output also can't be routed to a DM, a group DM, or a different channel that is private or externally shared. These limits apply to channel routines, the standing jobs in Claude Tag.